**The tenant Readiness page in Claude for Government**

The tenant Readiness page in Claude for Government shows every organization's readiness checklist in one place. A readiness checklist is the set of steps an organization still needs before its members can use Claude. Some of those steps wait on the tenant administrator, and the tenant administrator can clear them from this page. In an organization's own view, such a step can read **Waiting on your tenant admin**.